**Migration checklist: from an OpenAPI schema to Claude Opus 5.6 structured outputs**

Schemas copied out of an OpenAPI document often need edits before the Claude API can use them for structured outputs, the feature that holds a response or a tool input to a JSON schema. Work through these steps when the target is Claude Opus 5.6 or Claude Sonnet 5.6.

1. **Remove keywords that JSON Schema doesn't define.** On these two models, OpenAPI's `nullable` or a custom extension such as `x-order` returns a 400.
2. **Rewrite nullable fields.** A plain nullable string becomes `"type": ["string", "null"]`. A field that has `enum`, `const` or `allOf` uses `anyOf` with `{"type": "null"}`.
3. **Close every object.** Each one, nested objects included, needs `additionalProperties: false`. No other value is supported.
4. **Drop unsupported constraints.** These are `minimum`, `maximum`, `multipleOf`, `minLength`, `maxLength` and complex array constraints. Recursive schemas are unsupported as well.
5. **Keep what is supported.** The types object, array, string, integer, number, boolean and null carry over, along with `enum`, `const`, `anyOf`, `allOf` and `$ref`/`$defs`.

Before:

```json
{
  "type": "object",
  "properties": {
    "carrier": {"type": "string", "nullable": true, "x-order": 1},
    "status": {"type": "string", "enum": ["packed", "shipped"], "nullable": true},
    "boxes": {"type": "integer", "minimum": 1}
  },
  "required": ["carrier", "status", "boxes"]
}
```

After:

```json
{
  "type": "object",
  "properties": {
    "carrier": {"type": ["string", "null"]},
    "status": {"anyOf": [{"type": "string", "enum": ["packed", "shipped"]}, {"type": "null"}]},
    "boxes": {"type": "integer"}
  },
  "required": ["carrier", "status", "boxes"],
  "additionalProperties": false
}
```

The lower bound on `boxes` no longer appears in the schema, so the application checks it after parsing.